**Paused response, `content` is `[]`. Do I add an empty assistant message before resuming?**

No. When no block of the paused turn is complete, send `messages` unchanged and supply only the token. Resumable Messages (beta) on the Claude API treats all the requests as one assistant turn, and `messages` reflects that. Once a response has complete blocks, put them in a single `assistant` message at the end of `messages`. Every later response of the turn adds its `content` to that same message rather than to a new one. For example, if the first pause yields a thinking block and the second yields a text block, the third request has one `assistant` message that holds both. `resumption.token` always takes the token from the latest response.